The backend lead of a home-repair chat service expects a large project when customers ask to upload photos of leaks and cracks. She sketches a separate pipeline for pictures, with its own request flow and its own kind of response.

With Claude's vision capabilities on Google Cloud's Vertex AI, that second pipeline is unnecessary, because a conversation with images works just like a text-only one. Her server sends Claude a user message that contains both an image block, holding the base64-encoded picture, and a text block, holding the question. Claude responds with a text message analyzing the image. The Claude Academy course illustrates this with a picture whose reply begins "I see a tall tree". For the repair service, the change is to add the image block to the user message; the reply still arrives as text.